**When a workflow moves from a website to a desktop app**

Filling in a web form and switching between tabs happens entirely inside webpages, which suits the browser use tool (`browser_toolset_20260801`). If the workflow instead has Claude operate a separate desktop application, the task has left the browser and needs a whole desktop. Anthropic's tool for that situation is the computer use tool, which operates through screenshots and coordinates only.